Where prompts and responses are stored tells you more than the status label does. As long as your own Amazon S3 bucket is unconnected, Amazon Bedrock keeps copies of them in AWS-managed storage, and that setup isn't Enterprise Frontier Safeguards (EFS). A displayed value of `enabled` does not alter this. To confirm that the EFS beta is live on Bedrock, verify that your organization's bucket has been connected.